**`organization_plugin_id` in Get Plugin Usage**

`organization_plugin_id` is a string-or-null field in the Claude API's beta Get Plugin Usage response (`GET /v1/organizations/analytics/plugins`). It holds the ID of the organization's own plugin that matches the row, and the Plugins API uses the same ID. The field is null when there is no match or the ID is unknown. Usage reported for this ID may include other plugins with the same name. A future API version will move this ID to `plugin_id`.